**The "Create your first cloud environment" form**

The **Create your first cloud environment** form can appear during Claude Code web onboarding on Team and Enterprise plans. Keeping the form's defaults and clicking **Create & finish** creates the **Default** cloud environment, in which cloud sessions can run. Not everyone sees the form: in some organizations, claude.ai/code creates that same **Default** environment for the user.